A hospital network's IT director has spent months locking down the AI agents her team deployed, and she wonders whether the job is finished. Anthropic's Zero Trust for AI agents guide says it is not. Securing deployed agents is half the work, the guide argues, and the other half is running security operations fast enough to contend with attackers who are themselves AI-accelerated.

The guide's reasoning is about time. When exploits appear within hours of a patch, a response process that takes days is too slow. It also warns that agentic adversaries might attack hundreds or thousands of systems in the time a human needs to review a single alert. For the director, this means checking how quickly her team detects and responds, in addition to how well the agents themselves are hardened.